Since the path from Claude into the office network is encrypted, a developer at a wedding photography studio left the gallery server open: no login, delete tools enabled alongside search, and reachable from the guest Wi-Fi.

Encryption doesn't shift these duties. With a Claude Enterprise MCP tunnel, your organization is responsible for all content and traffic that transits the tunnel, and three tasks address this setup:

- **Require OAuth on each MCP server.** The tunnel doesn't authenticate to your servers, and Claude can call a route on behalf of any member.
- **Limit each server to the tools its purpose requires.** A gallery search server has no need for delete tools.
- **Restrict network access to the proxy and the MCP servers.** The proxy doesn't authenticate its caller, so any process that can reach it can reach your MCP servers.